**Who handles conflicts and retention in the product-legal plugin**

Checking for conflicts stays with the practitioner or the firm when a new client engagement (a matter) is set up in Anthropic's claude-for-legal product-legal plugin; the intake records the user's declarations and nothing more. Retention policy is left outside the tool as well, since a closed matter is archived and not deleted. Both limits are listed among the things the matter-workspace skill says it does not do.